**I set thinking `display` to `"summarized"` on the Claude API. The thinking text is short, so I'm paying for fewer output tokens, right?**

The short text doesn't reduce the count. Output tokens reflect the full thinking that Claude did, and the length of the summary you see is not what gets counted. With `display` set to `"summarized"`, the `thinking` field of each block contains a summary that keeps the key ideas, and you don't get the raw thinking there. A separate model produces that summary, and the model that did the thinking is never given it. So the visible text tells you what the reasoning covered, but it is a poor guide to token usage.